**Someone told me that once you launch a survey with the august connector in Claude, there's no tool to stop it or check on it. True?**

That's mistaken. The august connector, which can send surveys to whole segments of digital twins built from a company's user data, lists both `cancel_survey` and `get_survey_progress` among its tools. It has seven survey tools in all:

- `design_survey`
- `create_survey`
- `get_survey`
- `get_survey_progress`
- `get_survey_results`
- `cancel_survey`
- `list_surveys`

Designing a survey and creating one are separate tools, as are getting progress and getting results. An example survey request from august's listing is "Survey trial users on the one feature they went looking for and could not find".